Messages in a multiplayer trivia host pass through a Go service and then a Python worker before returning to Claude. Along the way object keys get sorted, a score of `1` turns into `1.0`, and stray newlines are trimmed. The developer is about to store raw request bytes to avoid any drift.

For these particular differences, raw storage is not needed. The Claude API's preserved-thinking prefix check, which confirms that the conversation before a replayed `thinking` block is unchanged, ignores:

- string content versus a single text block of the same text
- leading or trailing whitespace of a text block
- text blocks that contain only whitespace
- JSON key order
- `1` versus `1.0`

Thinking blocks that follow such differences remain valid. The tolerance for whitespace covers a block's edges and whitespace-only blocks, so check any other rewriting the two services perform separately.